**Our monitoring flags every system prompt diff as a preserved-thinking bug, even when a user clicks "reset". How do I tell real problems from expected ones?**

Mark the expected ones in your logs. Preserved thinking on the Claude API (Claude Fable 5.2, Opus 5.5 and later, and others) checks replayed `thinking` blocks against the `system` prompt that produced them, so the prompt stays frozen except at three deliberate boundaries:

1. A new conversation.
2. A reset that the user invokes.
3. A request after compaction that sends no thinking blocks.

Re-rendering is fine at those points and nowhere else. Have your code log each boundary when it happens, so that a diff there isn't mistaken for a bug. Note the condition on the third case: a post-compaction request that still sends thinking blocks doesn't qualify.